**What actually ends a stored file's life in Claude's Files API?**

*Experienced with object stores, new to this one. I want the exact triggers for my lifecycle diagram.*

Draw two arrows out of the "stored" state. The first is explicit deletion, where you remove the file with the Files API's delete operation. The second is expiration, where the file reaches the expiration that was configured for it. Until one of those two events happens, the file is retained.

This retention rule is the detail that accompanies the Files API's zero data retention status, which is "Not eligible". It applies to the `/v1/files` endpoint. The behavior fits the feature's design, since a file is uploaded once so that its `file_id` can be referenced across many later requests.